Custom UI Mode has its own branch in the Zoom Windows Meeting SDK's hierarchy, and the objects on that branch are factory-created. The singleton hierarchy guide in the partner-built Zoom plugin (Anthropic's knowledge-work-plugins repository) places three of them at Level 2: `ICustomizedShareRender`, `ICustomizedImmersiveContainer` and `ICustomizedVideoContainer`. The Level 1 service at the head of this branch, one step below the global factory functions in `zoom_sdk.h`, is `ICustomizedUIMgr`.